Noor coordinates product launches, each with many linked steps. She would hand routine parts to AI, provided that the hard calls still come back to the person responsible and she can see what the AI did.

Asana AI Teammates match that arrangement. Anthropic listed them on November 4, 2026 among the productivity apps added to Claude Marketplace, where teams find partner tools and services for Claude. Anthropic describes them as prebuilt agents that use context from the Asana Work Graph.

Each agent has its own identity, scoped permissions and audit trail, so Noor has a record for each one. Asana AI Teammates help teams handle multi-step work, and they route decisions that need judgment to the owner. Her company can request to buy from Asana's listing on Claude Marketplace.